`updatePrompt()` is the function in the prompt output pattern of the `playground` skill, from Anthropic's claude-plugins-official repository. It builds a `parts` array, adds a value only when it differs from `DEFAULTS`, uses qualitative language alongside numbers, and joins the parts into a sentence. The example describes shadow blur as "a pronounced shadow" or "a subtle shadow".

```javascript
function updatePrompt() {
  const parts = [];

  // Only mention non-default values
  if (state.borderRadius !== DEFAULTS.borderRadius) {
    parts.push(`border-radius of ${state.borderRadius}px`);
  }

  // Use qualitative language alongside numbers
  if (state.shadowBlur > 16) parts.push('a pronounced shadow');
  else if (state.shadowBlur > 0) parts.push('a subtle shadow');

  prompt.textContent = `Update the card to use ${parts.join(', ')}.`;
}
```